**A blank variable and a 400**

A shell script at a bike-rental company loops over exported rows and asks for proof that each event was logged. Some rows use `-1` as a placeholder and others hold text, and those requests come back `400`.

The script calls the inclusion endpoint of the Access Transparency transparency log (beta), `GET /v1/compliance/transparency_log/inclusion` in the Compliance API. It returns a proof that the event at one position is in the log. A `400` results when `leaf_index` is absent, or when its value is anything other than an integer of zero or more.

The remedy is to correct the input, sending the `transparency_log_leaf_index` that the Activity Feed supplied with the event, for example `?leaf_index=41`. A well-formed position that the latest signed checkpoint does not cover produces `404` instead.